Faster and richer analysis of risk positions is what Millennium's risk managers are meant to gain from a tool that combines the investment firm's proprietary data with Claude. Anthropic's August 6, 2026, article presents the tool as an extension of Millennium's existing use of Claude, designed for critical workflows in risk. The two companies refer to it as Millennium's digital risk analyst.